**How Claude Opus 5.6 handles an unannounced note**

Claude Opus 5.6 might pass over a decision or handoff note that an application places after tool results in a Claude API conversation. The remedy lies in how the note begins: its first line should introduce it, and the decision or handoff content follows. This guidance is specific to Claude Opus 5.6 and to notes in that position, following tool results.